**Q: My `claude-opus-5-6` agent starts three crawls in parallel with async tools on the Messages API, and it also has a custom cancel tool. How will Claude know which crawl is which?**

Give it an identifier. In the `content` of each running result (the first `tool_result`, with `status: "running"`), say that the work is still running and include what identifies it, such as a job ID. Claude needs that ID if another of your tools accepts one, as a cancel tool might.

```json
{ "type": "tool_result", "tool_use_id": "toolu_03", "status": "running", "content": "Crawl job-17 is still running." }
```

With several calls running at once, repeat the ID in each late result, the later `tool_result` for the same call. That can help Claude tell which call the output belongs to:

```json
{ "type": "tool_result", "tool_use_id": "toolu_03", "content": "job-17: crawled 240 pages." }
```